**Custom authorization service plus Google sign-in: who blocks outsiders?** *We replaced the built-in roles on our self-hosted Claude Managed Agents server with our own service. I left a tight `roles` list in place as a second layer.*

That list isn't acting as a second layer. Once your own authorization service replaces the built-in roles, the server stops reading `roles`, the entries that normally map groups to `admin`, `developer`, or `user`.

Google makes this important, because it signs tokens for all its customers under one issuer URL, and people outside your organization can get a token for your audience. With built-in roles, only the `roles` entries stop them. In your setup the job falls to your authorization service, which must refuse outsiders itself. GitHub Actions and other providers shared among organizations need the same treatment.